Overnight, a parts-catalog assistant had to give up on renewing a dealership's Claude credentials after two `5xx` responses in a row. Eighty more dealerships are queued for renewal, and the scheduler is about to work through them.

In Linked billing, part of the Claude Platform OAuth beta, a lost network connection, a `5xx` or a timeout during a token refresh can mean that `auth.claude.com` has a fault. Continuing down the queue could cost more customer connections. When such a failure has forced the app to stop refreshing one customer, it proceeds like this:

1. Pause the refreshes of all other customers.
2. Refresh a single customer as a test.
3. Resume the rest only after that refresh returns new tokens.

If the test gets `invalid_grant`, the app tries a different customer. After any other result, the rest stay paused and the failed test is handled according to its error type.